**What happens when the Ruby SDK runs out of connections?**

*Heavy concurrency on one Claude API client in Ruby. All connections busy. Does the next request fail or wait?*

It waits. Each `Anthropic::Client` in the Anthropic Ruby SDK draws from its own HTTP connection pool, 99 connections by default. Once every available connection is checked out, further requests queue until one becomes available.

Time spent in that queue counts toward the request timeout, so a request has less of its allowance left by the time it gets a connection. This matters most with short limits, such as `Anthropic::Client.new(timeout: 20)` for 20 seconds. The default for non-streaming requests is 10 minutes. On timeout the SDK raises `Anthropic::Errors::APITimeoutError`, and requests that time out are retried by default.